**First time printing a Claude Managed Agents webhook body, and it's nearly empty. Did I misconfigure something?**

Nothing is wrong. The payload is thin on purpose: it carries the event type and resource IDs only. Details such as `outcome_evaluations` and credential secrets are deliberately left off the webhook body.

When your handler needs more than the notification, use the ID in the event to fetch the resource. In Python, after `client.beta.webhooks.unwrap()` has verified and parsed the request into `event`:

```python
data = event.data
if data.type == "session.status_idled":
    session = client.beta.sessions.retrieve(data.session_id)
```

One field needs a different route: `stop_reason` is on neither the webhook nor the session object, so list the session's events to get it.